**Q: I'm in finance, not engineering. Did non-technical teams at League actually use Claude, and were they ordered to?**

They used it, and Anthropic's case study says adoption outside engineering didn't need a mandate. League's chief operating officer scheduled Claude to run tasks overnight, and when the results showed up in Slack, the most common reply was a request for access. The finance team automated more than 60 of its processes and built them largely itself. One designer who kept spotting UI bugs had never opened a pull request and was told to ask Claude to open one; designers began shipping fixes directly. CTO Dan Galperin said, "Everyone is becoming a product developer."